**A slow policy helper stops Claude Code from starting**

By default, Claude Code gives a policy helper (the executable an organization deploys to compute managed settings) ten seconds, or `10000` milliseconds, to finish. A helper that is still running after that is treated like one that returned a non-zero exit code, so a launch that hits the limit ends with Claude Code refusing to start. Administrators can change the wait to another integer count of milliseconds, but not to less than `1000`. The managed key that controls it is `policyHelper.timeoutMs`:

```json
{"policyHelper": {"path": "/usr/local/bin/claude-policy", "timeoutMs": 5000}}
```